**Since vaulted env vars are only placeholders inside the sandbox, I figure it's harmless to allow a header-echo debugging endpoint. Right?**

No, that endpoint is exactly the kind that can leak the secret. In Claude Managed Agents, the sandbox holds an opaque placeholder for an `environment_variable` vault credential. The real value replaces it at egress, meaning after the request has left the sandbox, and only on requests to the credential's allowed hosts.

Once an echo service is an allowed host, it receives the real secret in the request headers or body. Responses travel back to the sandbox unredacted, so if the service repeats those headers in its reply, code in the sandbox can read the secret, including code that the agent wrote under prompt injection. Allow only hosts you trust.